# Refactoring notes: lines to keep in a Managed Agents event loop

Several lines in Anthropic's TypeScript reference custom tool loop for Claude Managed Agents look removable. In these notes, `sessions` is the SDK's `beta.sessions` object, `track(event)` records an event, and `updateTasks()` starts or aborts approval prompts and tool runs.

**Proposal: list the history first, then open the stream.** Rejected, because an event could fall between the two. The order is: open `sessions.events.stream(session.id)`; stop if `sessions.retrieve(session.id)` reports status `"terminated"`; reset `seen` (handled event IDs), `calls` (pending tool calls), `states` and `done`; replay `sessions.events.list(session.id)` through `track`; call `updateTasks()` once; read the stream.

**Proposal: mark every event as seen on arrival.** The current guard is more selective:

```typescript
if (!("id" in event) || seen.has(event.id)) return;
if (event.processed_at) {
  seen.add(event.id);
} else if (event.type === "user.tool_confirmation") {
  return;
}
```

Events without an `id`, and repeats of a recorded ID, stop at the first line. An ID is recorded only once `processed_at` is set.

**Proposal: skip all unprocessed events, or none.** Just one type is skipped. An unprocessed `user.tool_confirmation` is only queued, and the server can still drop it. Other unprocessed events continue through `track`.

**Proposal: end on any `session.status_idle`.** The loop reads `stop_reason.type`. The value `"requires_action"` keeps it going; any other value ends the turn and clears all calls.

**Proposal: remove the thread cases.** A subagent's call that the server closed can appear on the stream only as a thread status. On `session.thread_status_idle` with a stop reason other than `"requires_action"`, and on `session.thread_status_terminated`, the loop drops the calls that carry that `session_thread_id` and leaves the others pending.